**`prefix_mismatch_behavior` is per request**

`prefix_mismatch_behavior`, found at `thinking.block_binding` under the Claude API beta header `thinking-binding-controls-2026-08-01`, governs only the request that includes it. It doesn't carry over to later turns, and it doesn't repair a thinking block. On models with preserved thinking, such as Claude Fable 5.2, a block that fails the prefix check (its `system`, `tools`, or earlier messages changed) is invalid again on each later request that sends it, for as long as the change remains. Each request that should get `"error"` or `"drop_block"` handling must include the setting.